**One Claude Enterprise account is showing odd activity. Can I cut off its sessions while we look into it, without deciding on removal yet?**

That is one of the cases the sign-out endpoint is meant for. The Admin API's `POST /v1/organizations/users/{user_id}/sign_out`, in beta for Claude Enterprise organizations, signs the member out of Claude on every browser and device and leaves them in the organization. It also fits a lost or stolen device or a security incident. Your key needs the `write:members` scope, and the request needs the header `anthropic-beta: admin-user-sign-out-2026-10-08`.

Know the reach before you call it: the sign-out applies to the person's whole Claude account, including sessions in other organizations and on an individual plan. The member can also sign in again right away.